How much is the retry discount worth in dollars? A team whose tool migrates legacy code wants a number before changing anything. A typical request reads 100,000 tokens of repository context from Claude Opus 5.5's cache, is refused, and is retried on Claude Opus 4.8, where the prompt has the same count.

The discount is fallback credit, a Claude Platform beta that requires the header `fallback-credit-2026-07-01` on the refused request. The refusal carries a credit token, which the retry redeems within 5 minutes. In USD, those 100,000 tokens cost:

- Without the token: $0.625, as 5-minute cache writes at $6.25 per million.
- With the token: $0.05, as cache reads at $0.50 per million.

These figures cover only the cached tokens, and everything else on the retry is billed at usual model prices. Cache read prices differ by model, so another fallback model needs its own calculation.